**Q: Okay, so say I hook Read AI up to Claude. I'm new to all this and honestly can't picture what I'd do with it day to day. Any concrete ideas?**

Read AI's listing in the Claude marketplace suggests five uses for the AI meeting notetaker, all done inside Claude:

- Draft follow-up emails from a sales call.
- Turn the transcript of a customer interview into product requirements.
- Recap a week of standups.
- Prepare for your next meeting using context from the last one.
- Update your CRM (customer relationship management system) with call notes.

Each of these starts from meeting material that Read AI brings into Claude, such as notes, transcripts, summaries and action items.